**Where did "Ask before acting" and "Act without asking" go in Claude Cowork? I can't find them.**

They were renamed. Claude Cowork has three modes that control when Claude asks your permission before taking an action, such as using your connectors:

- **Manually approve (Manual)**, formerly "Ask before acting"
- **Automatically approve (Auto)**
- **Skip all approvals (Skip)**, formerly "Act without asking"

You can switch modes at any time from the mode selector in the chat box. If you have the new Claude experience, which merges chat and Cowork, the permission setting in the message box offers Auto and Manual. On Team and Enterprise plans, your admin decides whether Auto is available.